**`param.NullStruct`, `Optional.empty()`, `Nullable::Null` and `extraBodyParams`**

`param.NullStruct` in Go, `Optional.empty()` in Java, `Nullable::Null` in Rust and `extraBodyParams` in PHP are the forms that those SDKs use to send `"budget": null`, which removes the budget of a Claude Managed Agents (beta) session. The removal is irreversible.

Go:
```go
Budget: param.NullStruct[anthropic.BetaManagedAgentsBudgetLimitParam]()
```
Java:
```java
.budget(Optional.empty())
```
Rust:
```rust
.budget(Nullable::Null)
```
PHP:
```php
requestOptions: ['extraBodyParams' => ['budget' => null]]
```